# Questions and answers about `/loop` and Desktop tasks in Claude Code

**What do I have to type after `/loop`?**
Nothing is required. The `/loop` bundled skill repeats a prompt while the session stays open, and its interval and prompt are both optional. `/loop 5m check the deploy` runs on a fixed schedule. `/loop check the deploy` runs at an interval Claude picks each iteration. A bare `/loop`, or one with only an interval, runs the built-in maintenance prompt, or your `loop.md` default prompt if that file exists.

**How do I know a fixed-interval loop was scheduled?**
Claude confirms the cadence and the job ID after converting your interval to a cron expression and scheduling the job. This command gets such a confirmation:

```text
/loop 5m check if the deployment finished and tell me what happened
```

**Can I cancel a loop whose interval Claude chooses?**
Yes. A dynamically scheduled loop is included in your scheduled task list, so you can ask Claude to list it or cancel it.

**Does a dynamic loop run forever?**
No. It expires 30 days after it starts.

**What if the job needs my local files but I don't want to keep a session open?**
Use a Desktop scheduled task. It runs on your machine with access to local files, needs no open session, and persists across restarts, though the machine must be on. Its MCP servers come from config files and connectors, and you configure permission prompts for each task.

**How often can a Desktop task run?**
That depends on how the schedule is set. The minimum is 1 minute when Claude sets it and 1 hour in the forms.